**`inferenceCredentialHelper` and other bootstrap-deliverable keys in Claude Desktop**

`inferenceCredentialHelper` (with its TTL, timeout, and silent-refresh keys), `disableDeepLinkRegistration`, `microsoftAuthBroker`, `userContentRendererUrl`, `inferenceFoundryTenantId`, `inferenceFoundryClientId`, `inferenceBedrockProfile`, `inferenceBedrockAwsDir`, `inferenceBedrockAwsCliPath`, and `inferenceVertexCredentialsFile` became deliverable by a bootstrap server in Claude Desktop v1.25927.0 (2026-08-04). A bootstrap server supplies configuration remotely. Among these keys, the ones that name a local executable were routed through the `trustBootstrapLocalExec` consent prompt. That trust key was renamed `trustBootstrapDelivery` in v1.26832.0.